**Self-test: predict what the upgraded Claude SDK does**

Each item assumes the SDK release for API version `2026-10-21`. Decide on the outcome before reading the answer.

**1. Ruby.** A container sets `ANTHROPIC_API_KEY=""` and a real `ANTHROPIC_AUTH_TOKEN`. The code calls `Anthropic::Client.new` with no arguments. Which credential is sent?

The token. An empty key or token variable now counts as unset. In earlier versions the empty key would have masked the token and everything behind it. The search order itself is unchanged: key, token, `ANTHROPIC_PROFILE`, workload identity federation variables, active profile on disk.

**2. Ruby.** Both variables hold real values and no credential is passed. What does `client.auth_token` return?

It returns `nil`, and the key is used. Standard error also receives one warning per process through `Kernel#warn`: `Anthropic: ANTHROPIC_API_KEY and ANTHROPIC_AUTH_TOKEN are both set. Using ANTHROPIC_API_KEY.` Unsetting the variable that isn't needed silences it.

**3. PHP.** No key, token, or `ANTHROPIC_PROFILE` is set. The federation variables are present, and the `active_config` file names a profile. What does `new Client()` choose?

The federation variables. They now rank above the active profile, which is the reverse of earlier PHP releases.

**4. PHP.** None of those environment variables is set, and there is no `active_config` file. Is a profile used?

Yes, the one called `default`. Earlier versions used no profile in this situation.

**5. C#.** An app on v13 of the `Anthropic` package gets an `IChatClient` from `AsIChatClient()` and sets `ChatOptions.Temperature`. Does the value take effect?

No. The `IChatClient` adapters in v13 ignore `ChatOptions.Temperature`, and they ignore `ChatOptions.TopK` and `ChatOptions.TopP` as well.